The operations manager of a ski resort wants a weekly slideshow of what the lift-pass agent saw as it clicked through the old ticketing program. The developer starts hunting for an Anthropic download link for those pictures.

The pictures have to come from the resort's own system. The agent uses Claude's computer use tool, which gives Claude screenshot, mouse and keyboard control of a desktop, and that tool is client-side: the resort's application runs every call. Screenshots, mouse actions, keyboard inputs and any files in a session are captured and stored in the resort's environment, not by Anthropic. The slideshow therefore has to be built from images that the application saves as it captures them.

Anthropic does process the screenshot images and action requests in real time as part of each API call, and the API and data retention policy governs retention of those requests.